**Why did Claude Code's auto mode refuse to write to our team's cloud bucket? It's our own bucket.**

The classifier behind auto mode doesn't know it's yours yet. Out of the box it trusts exactly two things: the working directory and the remotes configured for the current repo. Anything beyond that can look like an action aimed outside your environment, which is one of the things the classifier blocks.

So writing to a team cloud bucket is blocked by default, and so is pushing to your company's source-control org. Both stay blocked until you add them to `autoMode.environment`, the field that lists the repos, buckets, and domains you trust. Set it in `~/.claude/settings.json` or managed settings, since the classifier ignores `autoMode` in project settings.